**I read that an orchestrator beat a solo Claude model on easy research tasks. Is tracking spend enough when I try to reproduce that?**

Track accuracy as well. The result you read about concerns routine work with a long cost tail, and it came from an easy slice of BrowseComp on earlier models. That measurement covered only the problems that the delegated configuration, an orchestrator model with its subagents, answered correctly in every run. Problems it sometimes got wrong were outside the sample.

Because of that limit, measure this case first when you evaluate multiagent orchestration in Claude Managed Agents. Write an outcome check for each task, and record the score together with cost per task for both the delegated setup and the single model.